**How do late results get delivered once Claude has stopped, and is there a catch?**

*My async job on the Claude API sometimes finishes after Claude's turn is already over.*

You can send a `user` message that contains only the late results, meaning the results of async calls that arrive after the call itself. The catch is authorship. That message carries the `user` role, but your application produced it and the user wrote none of it.

So if Claude's next response includes a risky call, such as a refund or a deploy, don't count the results-only message as the user's approval. Let the call go ahead only when your own records, filled from the approver or the checking system, show that the approval or check passed.